**`display` `"omitted"` and `"summarized"` compared (Claude API)**

`display` is set inside `thinking` on a Claude API request. Its `"omitted"` value, the default on many models, returns thinking blocks that carry a signature and no text. Choosing `"summarized"` is the fix for that empty field. This fragment shows only the relevant field:

```json
{"thinking": {"display": "summarized"}}
```

An empty block that has a signature is valid and goes back to the API like any other block. Claude Opus 5.6 and Claude Sonnet 5.6 can return an empty block even with `"summarized"`.